`replace_triggered_by` forces a replacement without Terraform telling the Anthropic Terraform provider, and the same is true of `-replace` and of a tainted resource. If the resource has `deletion_protection` on, the argument that blocks destroying or replacing it, the apply fails even though the plan ran without errors. The failure can be costly, because the apply can destroy resources that depend on the protected one before it stops. Turn protection off first, in a separate apply.